Four messages from the end is where a history splits when the last two turns are kept, counting a turn as a `user` message and the assistant's answer to it:

```python
KEEP_TURNS = 2
split = -2 * KEEP_TURNS
older, recent = history[:split], history[split:]
```

The boundary falls between a reply and the next `user` message, which is an accepted position under the kept-thinking rule about cuts. A good boundary alone does not guarantee valid thinking: on a model with preserved thinking, every condition for kept thinking must be met. The Python above is the whole-turn cut of keep-tail compaction, a beta of the Claude Messages API.